**Hosts, path prefixes, headers: do all the lists on a Claude Tag credential share the same maximum? I assumed 100 across the board.**

They don't. Only `allowed_hosts`, the hosts that get the credential, goes that high: it takes 1–100 entries. `path_prefixes`, which narrows the credential to certain paths, stops at 8 entries, and each entry can be at most 128 bytes. The `headers` list of a `bearer` credential takes 1–16 entries.

The lower bounds differ too. `allowed_hosts` and `headers` need at least one entry, while an empty `path_prefixes` list is valid and matches every path. A request outside any of these limits gets `400` with no error code from the Claude Tag API, a beta that only Claude Enterprise organizations can use.